During a spot check, a logistics firm finds that its transcript warehouse lacks the closing exchange of a few Claude Code conversations. The logs show no errors. The sync job saves its run time and asks for everything active since exactly that instant.

That exact boundary causes the loss. On the Compliance API's local session list, `GET /v1/compliance/apps/sessions/local` (Claude Enterprise only), `updated_at` is a lower bound. For a session still active at a page boundary or at the upper end of a `created_at` window, it can briefly trail the real last activity. New calls also become queryable only after a short processing delay, typically within minutes.

If a session's final call was still indexing when a run happened, and the next `updated_at.gte` equals that run's time, no later run returns the session. The drop is silent and permanent. Set the bound a few minutes before the previous run's start instead.